Opening a file in `vim`, paging through a log with `less`, or answering a password prompt all require someone to type into a running program. Launching a desktop application requires a graphical interface. Neither kind of task works in the session behind the Claude bash tool. That session is limited to the command line, so GUI applications are excluded, and it cannot run any command that waits for input on stdin. Agents built on the Claude API should stick to commands that finish without further input.